**Project states that a tagging system must handle in claude.ai**

The project tag endpoints (beta) work with two kinds of claude.ai project: classic projects and projects in the new projects experience. For the second kind, responses carry the project's `chan_` ID in `claude_project_id`. Beyond the kind, two conditions change what a tag request means.

**Archived by upgrade.** An archived classic project might have been upgraded. Upgrading archives the classic project and creates a separate one, with a separate ID, in the new projects experience. Both IDs remain usable with the endpoints, but they address different projects. The division is by time:

- Usage from chats and sessions started before the upgrade is still counted under the classic project and the tags it holds.
- New work happens in the upgraded project, so only that project's ID tags it. Setting a tag with the classic ID after the upgrade changes the classic project alone.

Tags normally carry over to the upgraded project. The exception concerns projects upgraded on or before November 30, 2026, whose tags might need adding a second time.

**Protected by trusted devices.** Protection limits a project in the new projects experience to devices that people have registered as trusted. It can begin at creation: when Require trusted devices is on, a private project made on a trusted device can start out protected, and it remains so after the organization switches the setting off. The setting lives in Organization settings, on the Capabilities page, under Remote sessions.

Since an Admin API key is not bound to a device, asking for a protected project's tags yields the `404` error used for deleted projects. The tags stay on the project, and no API reports which projects are protected.